**I added `.addMcpServer(...)` to my Managed Agents agent in Java and thought that alone would hand it the server's tools. Did I skip something?**

Yes, there is a second piece. In the Anthropic Java SDK (beta Claude Managed Agents), `.addMcpServer(...)` declares the server, and an MCP toolset entry gives the agent that server's tools. Add a `BetaManagedAgentsMcpToolsetParams` with `.addTool(...)` on the same `AgentCreateParams.builder()` chain:

```java
.addMcpServer(BetaManagedAgentsUrlMcpServerParams.builder()
    .name("github")
    .url("https://api.githubcopilot.com/mcp/")
    .build())
.addTool(BetaManagedAgentsMcpToolsetParams.builder()
    .mcpServerName("github")
    .build())
```

The string in `mcpServerName` matches the `name` on the declared server, which is `"github"` in both places here. The toolset identifies its server by that name, while the URL appears only in the declaration. Both classes are imported from `com.anthropic.models.beta.agents`.